**Exact list, please: on which Claude models does `interleaved-thinking-2025-05-14` produce thinking between tool calls with a fixed budget?**

Seven models interleave extended thinking (thinking type `"enabled"` with `budget_tokens`) when the beta is sent:

- Claude Opus 4.5
- Claude Haiku 4.5
- Claude Sonnet 4.5
- Claude Opus 4.1
- Claude Opus 4
- Claude Sonnet 4
- Claude Sonnet 4.6

The last entry carries a warning: this use on Claude Sonnet 4.6 is deprecated, and adaptive thinking replaces it. Claude Opus 4.6 is missing on purpose. It accepts extended thinking, yet the beta has no effect on it, so an Opus 4.6 agent that must reason between tool calls has to use adaptive thinking.